**Claude Code Base Action: authentication methods**

The Claude Code Base Action (`anthropics/claude-code-base-action`) is a GitHub Action that runs Claude Code inside GitHub Actions workflows. It can authenticate with Claude in three ways. The default is the direct Anthropic API, which requires either an API key or an OAuth token. The second option is Amazon Bedrock and the third is Google Vertex AI, and both require OIDC (OpenID Connect) authentication. For Bedrock and Vertex, OIDC is the only accepted method.